**I filter Compliance API transcripts by tool name to spot connector use, but Claude Science sessions never match. Do they not log connectors?**

The calls are there, inside code. Claude Science invokes connectors (MCP servers) from code it runs through its `repl` tool, so no block is named after a connector. Look in the `input` of `repl` `tool_use` blocks for calls like this:

```text
host.mcp("<server>", "<tool>", ...)
```

Parse the `input` string and match on the code it contains. Connector output shows in the matching `tool_result` only where that code printed it. When you call the local session messages endpoint (Claude Enterprise) for these sessions, pass `tool_use_input_max_bytes=-1`; otherwise the 10,000-byte default can cut a long script before the connector call appears.